The Probe SDK reference map, a file in the probe-sdk skill of the partner-built Zoom plugin for Claude (GitHub repository anthropics/knowledge-work-plugins), lists the core methods of the Zoom Probe SDK. It takes them from the SDK's global and class reference surfaces. There are eleven, given here in the map's order:

```
requestMediaDevicePermission
requestMediaDevices
diagnoseAudio
diagnoseVideo
startToDiagnose
stopToDiagnose
stopToDiagnoseVideo
releaseMediaStream
reportBasicInfo
reportFeatures
cleanup
```